A freelance developer is asked by a client whether Claude could build and maintain a small inventory app through a hosting plugin. Before answering, she wants to see which operations on projects and code the plugin exposes.

The Floot plugin's Claude marketplace listing names its tools, meaning the operations the plugin makes available to Claude. Those for projects, files and code include:

```
create_project
list_projects
list_files
edit_file
copy_file
delete_file
apply_patch
add_dependency
```

Going by the names, two concern whole projects, four concern files, one concerns patches and one concerns dependencies. They fit Floot's description of the workflow, in which the user describes an app and Claude writes the code in a Floot project. The developer can tell her client that creating projects, changing files and adding dependencies all appear in Floot's tool list.